Weeks of test runs have left a QA engineer with a pile of idle environments on her machine, and she expected them to vanish on their own. She uses the NVIDIA OpenShell quickstart for Claude Managed Agents in `anthropics/claude-quickstarts`, which creates one sandbox per session.

Stopped sandboxes are kept on purpose. Each holds on to `/workspace` for its session's next message, and none is ever removed automatically. When no session is live, one command deletes them all, together with their logs:

```sh
openshell sandbox delete $(openshell sandbox list --selector app=shs-openshell --names)
```

The inner command lists the names of the quickstart's sandboxes and the outer one deletes them. If she runs it again with no sandboxes left, it stops with `required arguments were not provided`. That error is harmless.